**`session.rtms_started`**

`session.rtms_started` is the webhook event that Zoom sends when an RTMS stream is ready for a Video SDK session. Its `object` contains `session_id`, `rtms_stream_id`, `server_urls` and `signature`. The Zoom plugin's RTMS webhooks reference warns that Video SDK payloads use `session_id` instead of `meeting_uuid`, and that the HMAC signature must use `session_id` in place of `meeting_uuid`.

```json
{
  "event": "session.rtms_started",
  "payload": {
    "account_id": "account_id",
    "object": {
      "session_id": "session_id",
      "rtms_stream_id": "stream_id",
      "server_urls": "wss://rtms-sjc1.zoom.us/...",
      "signature": "auth_signature"
    }
  }
}
```